**`data` and `next_page` in List Academy Enrollments responses**

`data` and `next_page` are the two top-level fields of a 200 response from `GET /v1/organizations/academy/enrollments` in the Claude API. `data` is an array of Academy Enrollment objects, each describing a member's progress in one Claude Academy course. `next_page` is a string or null, and its token is sent as the `page` query parameter to retrieve the following page. The endpoint takes an Admin API key with the `read:academy` scope and is open only to Claude Enterprise organizations, not Claude Platform (Claude Console) organizations or those with HIPAA readiness enabled.